**Self-test: does this certificate qualify for a Claude Enterprise MCP tunnel?**

Each item describes one property of a certificate that you bring to an MCP tunnel in Claude Enterprise. Assume that everything else about it is correct. **Your own CA** and **Your own server certificate** are certificate options, and CA stands for certificate authority.

1. A CA with a 4,096-bit RSA key, used with **Your own CA**.
2. The same CA, used with **Your own server certificate**.
3. A CA with a 1,024-bit RSA key, used with **Your own server certificate**.
4. An ECDSA CA with exactly 90 days left, used with **Your own CA**.
5. An ECDSA CA whose key has a passphrase, used with **Your own CA**.
6. A CA with `BasicConstraints` set to `CA:TRUE` but not marked critical.
7. A server certificate that you issued with no `ExtendedKeyUsage` extension.
8. A server certificate that you issued whose `ExtendedKeyUsage` omits `serverAuth`.

**Answers**

1. No. **Your own CA** permits only ECDSA keys, whatever the RSA size.
2. Yes. This option accepts RSA at 2,048 bits or larger, as well as ECDSA.
3. No. The key is below the 2,048-bit minimum.
4. No. More than 90 days must remain under **Your own CA**, and exactly 90 falls short.
5. No. The CA key for this option can't carry a passphrase.
6. No. The value is right, but the extension must be critical as well.
7. Yes. The `serverAuth` rule takes effect only if the extension is present.
8. No. Once the extension exists, it must include `serverAuth`.